# Inventory memo: what remains in our Google Cloud project after abandoned setups

**To:** cloud asset owners
**Subject:** unexplained keys, roles and buckets from Claude customer-owned storage

Customer-owned storage is a beta capability of Enterprise Frontier Safeguards that places a workspace's Sealed Safety Data in our own Cloud Storage bucket. Anthropic's record of a bucket is an External Storage in the Admin API and a storage destination in the Claude Console. This memo explains which events leave resources in the project.

**Name collision.** When the chosen bucket name turns out to be taken, the procedure is to delete the storage destination and redo the create-and-test steps with another name in a new empty folder. Expect the first Terraform apply's key and roles to still be in the project.

**Bucket used by another organization.** **Test setup** or the activate request can report this. The same restart applies, with a new bucket name and a new empty folder. Here the first apply's bucket remains too, along with its key and roles.

**Console deletion.** A destination marked **Needs setup** or **Ready** has **Delete** in its row menu under **Storage destinations**. Using it keeps the bucket and Anthropic's grants in place.

**API deletion.** The Python SDK equivalent is:

```python
client = anthropic.Anthropic()

deleted = client.beta.organization.external_storage.delete(
    "estrg_01SDCCSbTxrXDpWc1phhtcfK"
)

print(f"id: {deleted.id}")
```

It succeeds only for a record that no workspace has ever used, meaning status `pending_configuration` or `available`. Anthropic removes such a record immediately, and again the bucket and grants are left in the project.

| Event | Still in the project |
| --- | --- |
| Restart after a taken name | Key, roles |
| Restart after use by another organization | Bucket, key, roles |
| Record deleted in the Console or API | Bucket, Anthropic's grants |